**`x-claude-code-managed-settings-checksum`**

`x-claude-code-managed-settings-checksum` is one of Claude Code's gateway hint headers. Claude Code 2.1.327 (November 17, 2026) added it to that set. The header is sent where managed settings set `CLAUDE_CODE_GATEWAY_HINT_HEADERS=1`. That condition included setups whose managed settings already had the variable set before the release, so those setups started sending the new header as well.

```
CLAUDE_CODE_GATEWAY_HINT_HEADERS=1
```